A hiking-trail conditions service is writing an FAQ for customers, and one entry is still empty: which Claude models can run an agent that signs in to its MCP server under the agent's own identity?

That sign-in uses workload authorization grants in Claude Managed Agents, short-lived JWTs that identify an agent and its organization. The feature is in beta on the Claude API and available by request. It supports these models:

- Fable: `claude-fable-5-2`, `claude-fable-5-1`, `claude-fable-5`
- Mythos: `claude-mythos-5-2`, `claude-mythos-5-1`, `claude-mythos-5`, `claude-mythos-preview`
- Opus: `claude-opus-5-6`, `claude-opus-5-5`, `claude-opus-5`, `claude-opus-4-8`, `claude-opus-4-7`, `claude-opus-4-6`, `claude-opus-4-5-20251101`
- Sonnet: `claude-sonnet-5-6`, `claude-sonnet-5-5`, `claude-sonnet-5`, `claude-sonnet-4-6`
- Haiku: `claude-haiku-5-5`, `claude-haiku-4-5-20251001`

Two of the IDs carry a date suffix, `claude-opus-4-5-20251101` and `claude-haiku-4-5-20251001`, and the FAQ should print them in full.